# When the EFS setup check sends you to your Anthropic account team

Most of the final check for Enterprise Frontier Safeguards (EFS), a beta feature, on Claude Models on Google Cloud (Anthropic managed) is self-service. You send test requests with no sensitive data using the new workspace's ID, and you confirm that a new object arrives under `safeguards-data/slab/` in your organization's folder of the bucket. You keep sending only test requests for 10 minutes after that first object, and you verify on the Claude Console's Workspaces page that **Cases, transcripts**, under the workspace's **Data retention**, shows your bucket.

Two results can't be settled on your own. In both, real traffic waits until you have gone to the account team.

**1. Another workspace already sends data to the bucket.** New objects then don't show that this workspace's change took effect, so the object check doesn't count. A message might read:

> We turned on EFS for a new workspace, using a bucket that an existing workspace already sends data to. How can we confirm the change took effect before we send real traffic?

**2. Cases, transcripts is missing or doesn't show your bucket.** For example:

> On the Workspaces page, **Cases, transcripts** for our new EFS workspace doesn't show our bucket. We're holding real traffic.

A successful object check doesn't cancel the second result. The objects you see in the bucket are Sealed Safety Data. They don't tell you whether Transcripts arrive, or whether Safety Cases, which your team is responsible for reviewing under EFS, arrive.